During a weekend hackathon, a team is building a chess-commentary bot in PHP. They have no monitoring server and no time to install one, yet they'd like to watch each Claude call go by in the terminal.

OpenTelemetry tracing with a console exporter suits this, and the Anthropic PHP SDK works with it. A span is the record of one traced operation, and this complete setup prints each span to the console:

```php
$tracerProvider = new TracerProvider(
    new SimpleSpanProcessor((new ConsoleSpanExporterFactory())->create()),
);
Sdk::builder()
    ->setTracerProvider($tracerProvider)
    ->setPropagator(TraceContextPropagator::getInstance())
    ->buildAndRegisterGlobal();

$client = new Client();
```

The factory creates the console exporter, `SimpleSpanProcessor` wraps it, and the builder chain registers the provider globally. The `setPropagator` line is there because OpenTelemetry for PHP registers no propagator when built in code. All of this runs before the bot's first Claude call that should be traced.